For a chess coaching site, a developer is designing a side panel that shows what happened when the coaching agent asked a second model for help during an analysis. His mockup assumes readable advice will always be there to print.

The second model is an advisor in Claude Managed Agents, which a session can consult mid-turn once `advisor: {type: "enabled", model}` is set inside the `multiagent` configuration. Two facts about it affect the panel.

Advisor consultations use consultation threads, so a thread is the thing the panel represents. Delivery also comes in one of two forms, plaintext or redacted. A design that expects only plaintext covers one of those cases. He gives the panel two states: one that displays plaintext delivery, and one that notes a consultation whose delivery was redacted.